**Developer-triggered compaction in the Anthropic Python SDK tool runner**

Compaction swaps a long conversation history for a summary. Under the `compact-2026-09-04` beta, the developer chooses the moment. A request that carries the `compaction` param comes back with a single `compaction` block, and that block takes the place of the messages it summarizes.

The tool runner, created by `client.beta.messages.tool_runner()`, is an iterator that yields each reply and executes the tools requested in it. Its method `runner.compact_before_next_turn()` handles the compaction exchange. The runner leaves the beta to the caller, so `betas=["compact-2026-09-04"]` has to be passed.

Calling the method schedules work for later. The current turn finishes first, tool calls included, and a turn paused with `pause_turn` is resumed and completed. The runner then asks for a summary, adopts the compaction response as its message history and continues. On the last turn it compacts and stops. A call made before iteration begins makes the compaction the first request.

That request is trimmed, because the API rejects certain params alongside `compaction`. The runner omits `context_management`, `stop_sequences`, any `tool_choice` that forces a tool (`any` or `tool`), and the output format, whether it is set through `output_format` or `output_config["format"]`, including the format in each of the `fallbacks`. All of them are sent again on later requests.

The response arrives in the loop as an ordinary message with `stop_reason == "compaction"`, and it does not count towards `max_iterations`. Its summary is at `message.content[0].content`. The top-level `usage.input_tokens` and `usage.output_tokens` both read 0, and the cost of compacting is reported in `usage.iterations`.